`created_at` and `updated_at` are read-only timestamps on the Anthropic Terraform provider's `anthropic_beta_bedrock_memory` resource, both in RFC 3339 format. The first records when the memory was created, and the second records when it was last changed. To find out who made that change, look at `created_by` on the memory version that the resource's `memory_version_id` attribute references.